A fitter reads the morning page before heading to a faulty conveyor and needs to know whether its safety line means someone has already isolated the machine. It doesn't mean that.

The `daily-production-report` skill in the Claude for Manufacturing plugin states that "A lockout line is an instruction, not a status." On the report page and in any summary or message, it tells Claude to write "lock it out". Claude is never to write "it is locked out" or "keep it locked out" unless a person or a record says that the machine is locked out.

The exception changes only the permitted wording. Even when a person or record confirms the lockout, the lockout lines stay on the page. For the fitter, the line is a step to carry out before anyone works on the conveyor.